A fitness trainer knows a great deal about designing workouts and would like to earn from that knowledge beyond in-person sessions, yet he cannot program. Christel Buchanan, Founder and CEO of the no-code platform ChatAndBuild, named his profession in Anthropic's customer case study. "We've made entrepreneurship accessible to anyone with domain expertise," she said. Her three examples were a therapist who creates and monetizes therapeutic AI agents, a fitness trainer who builds personalized workout applications, and a financial analyst who creates DeFi (decentralized finance) strategy agents. Buchanan said that "Claude transformed us from a development platform into an entrepreneurship enablement engine." On ChatAndBuild, the trainer would describe his application in natural language, with no coding experience required.